"How much should the skills do?" is the question that Anthropic's legal-clinic plugin treats as its most important setting. A supervising professor answers with Guide, Assist or Teach, and `guide` is recorded when no choice is made. The practice profile stores the result as `pedagogy_default: assist | guide | teach`, and `/legal-clinic:build-guide` lets the professor vary it by document type afterward. `/legal-clinic:cold-start-interview` asks the question once the supervision style has been captured, and calls the setting the pedagogy dial.